An irrigation-planning product for farms calls Claude from a background worker, and the team wants that worker's access to be independent of staffing. Engineers come and go, and nobody wants the credential to break because the person who set it up resigned. They also want a clear way to shut the worker off when it is retired.

A service account key fits both needs. A service account (its ID starts with `svac_...`) is a non-human identity that the key acts as. Removing the user who created the key from the organization leaves the key working. Archiving the service account is what makes it stop.

Offboarding the creator therefore doesn't revoke this access, so retiring the worker means archiving its service account. The Admin API's service-account endpoints accept only an access token with the `org:admin` scope, sent in the `authorization: Bearer` header. The key itself is created in the Claude Console.